**Which cached segments survive an edit to a Claude prompt**

After part of a cached prompt is edited, only the segments positioned before the edit remain usable. The edited segment loses its cache entry, and so does every segment behind it, even if their own text is untouched. A change to the tool definitions at the very front of a Claude Messages API prompt therefore invalidates all later segments, whereas a change in the final segment leaves the preceding ones intact. This rule governs Claude prompt caching with multiple breakpoints, which are set through `cache_control`.